**Support ticket: "Where is fast mode for Claude Opus 5.6?"**

*Customer.* We call the Messages API on the Claude API and want the higher output speed of fast mode for Claude Opus 5.6. Later we plan to move the workload into Managed Agents. Where can this run?

*Support.* Claude Opus 5.6 is not one of the Claude API's fast mode models. For the Messages API, the Claude API covers four: Claude Fable 5.2, Claude Mythos 5.2 and Claude Opus 5.5 are available, and Claude Opus 5 is in research preview. Fast mode for Claude Opus 5.6 is offered on Google Cloud.

*Customer.* There are two Google Cloud offerings. Does the choice matter?

*Support.* For your first step, either works. Claude Models on Google Cloud (Anthropic managed) and Claude Models on Google Cloud (Google managed) both offer fast mode for Claude Opus 5.6 through the Messages API, along with Claude Fable 5.2 and Claude Mythos 5.2. Your second step narrows it to one. Only the Anthropic managed platform has fast mode in Managed Agents, and it is also the only one of the two with Claude Opus 5.5.

*Customer.* How is the setting applied once we have an agent?

*Support.* In Managed Agents, `speed: "fast"` goes on the agent's model object. Only Opus models are supported there. On Claude Models on Google Cloud (Anthropic managed), Claude Opus 5.6 and Claude Opus 5.5 are both available. On the Claude API, Claude Opus 5.5 is available and Claude Opus 5 is in research preview.

*Resolution.* The customer chose Claude Models on Google Cloud (Anthropic managed), the one platform with fast Claude Opus 5.6 in both the Messages API and Managed Agents.